**Q: A claude.ai connector in Claude Code is getting a 401, but `/mcp` doesn't flag it as needing authentication. Bug?**

That is intended behavior when the `401` comes from claude.ai rejecting your session token. Claude Code normally marks a remote MCP (Model Context Protocol) server as needing authentication after a `401 Unauthorized` or `403 Forbidden` response, but this case is an exception. The rejected token belongs to your login, and re-authorizing the connector can't fix your login, so Claude Code doesn't flag the connector. It shows the session-token-rejected state instead, which tells you the trouble is with the session token and not with the connector's authorization.